**I've got a Google identity token on Cloud Run. Do I just send it with my Claude API requests as the credential?**

Not directly, because there is an exchange in between. With Workload Identity Federation (WIF) on Google Cloud, the workload does three things:

1. Fetch the Google-signed identity token from the metadata server.
2. Exchange that token at `POST /v1/oauth/token`.
3. Call the Claude API using the access token that comes back.

You can recognize a successful exchange by its response: an `access_token` that begins with `sk-ant-oat01-`, and `expires_in`, given in seconds. The Anthropic SDKs perform the exchange and the refresh loop for you once you supply their identity token option, such as `identity_token_provider` in Python.